A support lead at a set-top box maker receives a ticket from a customer who installed her own altered software. She wants continued updates, and her box now breaks the communication rules of the company's network. The software is under the GNU General Public License v3.0, reproduced for FFmpeg 7.0.2 in THIRD_PARTY_NOTICES.md of the anthropics/skills repository.

The license requires Installation Information in some cases, meaning what is needed to install and execute modified versions in a User Product such as a household device. That requirement does not include continuing to provide support service, warranty, or updates for a work modified or installed by the recipient, or for the User Product it is in. Network access may be denied when the modification itself materially and adversely affects the network's operation or violates the rules and protocols for communication across the network.